**For Claude structured outputs in PHP, don't I have to maintain a JSON schema array next to my class and hydrate the object by hand?**

Neither step is needed. Structured outputs make Claude reply in JSON that follows a schema, and the PHP SDK can build that schema from your class's PHP 8 property types. It derives the JSON schema, transforms it, and gives you a typed instance from `$message->parsedOutput()`.

```php
use Anthropic\Lib\Concerns\StructuredOutputModelTrait;
use Anthropic\Lib\Contracts\StructuredOutputModel;

class Lead implements StructuredOutputModel
{
    use StructuredOutputModelTrait;

    public string $name;
    public bool $demo_requested;
}

$client = new Client();
$message = $client->messages->create(
    maxTokens: 1024,
    messages: [['role' => 'user', 'content' => 'Extract: John Smith wants a demo.']],
    model: 'claude-opus-5-6',
    outputConfig: ['format' => Lead::class],
);

$lead = $message->parsedOutput();
```

Check `$lead instanceof Lead` before reading fields, because a failed parse returns `null` or an error array.